**Setup steps delivered as one long paragraph**

A user asks a chat assistant on Claude Fable 5.1 for installation steps and gets unbroken prose where a list would have been clearer. The first place to look is the prompt. Compared with earlier models, which were heavy on bullets and bold, Claude Fable 5.1 applies bold sparingly and turns to headers, lists and quotation marks less often. An instruction written to restrain those older models, known as anti-formatting language, should be deleted or rewritten to describe the situations that call for particular formatting.